Two fields, `last_revoked_at` and `last_revoked_reason.type`, add detail when `GET /v1/user_profiles/{id}` reports a user profile as `disconnected` in Claude Platform OAuth linked billing (beta).

- `last_revoked_at` says when the last connection ended.
- `last_revoked_reason.type` says why it ended.

Anthropic documents the reasons `revoked_by_admin` (a member of the customer's organization with the Admin or Billing role unlinked the app) and `revoked_by_app_owner` (the app owner's organization or back end unlinked the customer). These reasons are examples, not a complete list.